**Surely the $10/$50 Claude Fable 5 has the freshest knowledge and the biggest window of the lineup? That's why we pay for it.**

Neither holds. Claude Opus 5.6, Claude Sonnet 5.6 and Claude Haiku 5.5 all match Claude Fable 5's 1M-token context and 128K-token max output, and each has a later reliable knowledge cutoff than Fable 5's January 2026.

| Model | Input / output per million tokens | Knowledge cutoff |
| :-- | :-- | :-- |
| Claude Fable 5 | $10 / $50 | January 2026 |
| Claude Opus 5.6 | $4 / $20 | October 2026 |
| Claude Sonnet 5.6 | $2 / $10 | October 2026 |
| Claude Haiku 5.5 | From $0.10 / $0.50 | June 2026 |

Haiku 5.5's figures are starting prices.